A senior support specialist at a brokerage takes over the conversations that automated service cannot finish. Too often they reach him late and with no notes, so a frustrated client has to repeat the whole story.

Anthropic's financial services guide to building autonomous AI agents addresses this with escalation and human-in-the-loop design, which it says ensures smooth handoffs for complex issues. The work is split three ways. Amazon Connect monitors sentiment and complexity scores and triggers escalation workflows when needed. Claude prepares a detailed summary that includes the history, the attempted resolutions and its recommendations. Lambda functions enable real-time expert guidance without interrupting the customer experience.

Under this design, the specialist would start each escalated case with Claude's summary of what happened, what was tried and what it recommends.